**Forum reply: "I can't add Claude's beta answer to my message list in C#"**

> I call `client.Beta.Messages.Create` with compaction on and count tokens with `client.Messages.CountTokens` in the same file. Putting the blocks of `resp.Content` into an assistant message won't compile, and I can't find `.ToParam()`. I planned to print the compaction block to see what is inside.

You can stop searching, because the Anthropic C# SDK has no `.ToParam()`. A response block is a `BetaContentBlock`, a request block is a `BetaContentBlockParam`, and the first is not assignable to the second. The conversion goes through each block's `Json` property:

```csharp
using System.Linq;
using Anthropic.Models.Beta.Messages;
using NonBeta = Anthropic.Models.Messages;

messages.Add(new BetaAssistantMessageParam
{
    Content = resp.Content.Select(b => new BetaContentBlockParam(b.Json)).ToList()
});
```

Wrapping the JSON keeps thinking blocks and compaction blocks intact when the reply goes back to Claude in the next beta request.

Since your file uses both client paths, note the third `using` line. Aliasing the non-beta namespace avoids error CS0104 (ambiguous reference). A bare `MessageCreateParams` then means the beta class, and non-beta types take the qualifier:

```csharp
var result = await client.Messages.CountTokens(new NonBeta.MessageCountTokensParams
{
    Model = "claude-opus-5-6",
    Messages = [new NonBeta.UserMessageParam { Content = "Hello" }],
});
```

Please drop the plan to print the compaction block. The `Content` of a `BetaCompactionBlock` may include secrets. It is null when compaction failed, so a null test gives you the outcome without exposing any text:

```csharp
foreach (BetaContentBlock block in resp.Content)
{
    if (block.TryPickCompaction(out BetaCompactionBlock? compaction))
        Console.WriteLine($"compacted: {compaction.Content is not null}");
}
```